`:succeeded` is a result type for Claude API Message Batches in the Ruby SDK, and it covers more than complete answers. Refused replies and cut-off replies are reported under it too. Before treating the text as finished, read `result.message.stop_reason`, the field that says why the reply stopped.

```ruby
client.messages.batches.results_streaming(batch.id).each do |entry|
  result = entry.result
  next unless result.type == :succeeded
  puts "[#{entry.custom_id}] #{result.message.stop_reason}"
end
```